**How to Set Up the Open Targets Connector in Claude and Claude Code**

The Open Targets integration lets Claude work with drug target and disease association data from the Open Targets Platform. It builds on Claude's ability to use remote connectors and adds an interface and instruction designed specifically for accessing and interpreting the Platform's data and analyses. There are three setup paths, and the right one depends on your role and on where you use Claude.

**If you are an Organization Owner on a Team or Enterprise plan**

1. Open Admin settings > Connectors.
2. Click "Browse connectors".
3. Click "Open Targets".
4. Click "Add to your team".

**If you are an individual Claude user**

1. Open Settings > Connectors.
2. Locate "Open Targets".
3. Click "Connect".

The two paths start in different menus. Owners work in Admin settings and finish with "Add to your team", while individuals work in Settings and finish with "Connect".

**If you use Claude Code**

Claude Code installs the integration as a plugin through slash commands. Add the life sciences marketplace first:

```
/plugin marketplace add anthropics/life-sciences
```

Next, install the Open Targets plugin from that marketplace:

```
/plugin install open-targets@life-sciences
```

Restart Claude Code once the plugin is installed. After the restart, check that the Open Targets server is connected by running:

```
/mcp
```

Open Targets' MCP Server Documentation holds the technical details of the integration.